**I'm new to AI agents. What kinds of jobs do Claude-powered agents on Lindy actually do?**

Anthropic's case study on Lindy, an automation platform for creating AI agents, groups the work into three main categories. In go-to-market workflows, agents handle initial outreach and qualification so that sales professionals can build relationships and close deals. In customer support, they resolve routine queries and leave complex issues to human agents. As executive assistants, they take care of scheduling and information synthesis, which gives leaders more time for strategic decision-making. Claude powers the agents in all three categories.